Aiko leads quality assurance for a fitness app. Her team sees the code only once developers declare it finished, and with AI writing features faster, bigger batches land on her at each handoff. She has tried booking extra testers for the end of every sprint.

Her setup matches the traditional Test stage of the software development lifecycle (SDLC), which places QA gates at stage boundaries. Claude Academy's AI-native SDLC playbook describes the other end of the spectrum: continuous evals, short for evaluations, woven through implementation. Checking happens while the software is being built rather than being saved for the boundary between stages. For Aiko, the change is one of timing, from a checkpoint at handoff to ongoing evaluation during development. A starting point in the playbook's Test stage is the play "Give Claude a feedback loop," which has no prerequisites.